**Q: Which plugins can my automation actually manage with the Claude Enterprise Plugins API?**

Look at `owner.type`. When it is `organization`, the plugin lives in an organization-owned marketplace and you can manage it through the API. Its installation settings, set for the whole organization or for one group, determine who can use it.

One exception applies: if the plugin's marketplace is synchronized from Git (source `github`, `gitlab` or `public_git`), the plugin can't receive uploads or be deleted through the API. Those changes belong in the repository.

To list organization-owned plugins with the Python SDK:

```python
client = anthropic.Anthropic()

plugins = client.organization.plugins.list(owner_type="organization", limit=20)

for plugin in plugins:
    print(f"{plugin.id}: {plugin.name}")
```

Listing needs an Enterprise Admin API key with a read scope such as `read:plugins`.